Someone who wants Claude to have skills, commands, and connectors suited to their own workflow needs a plugin, the package that bundles those three things. Getting one does not require authoring files by hand. In claude.ai and in the Claude desktop app, the person can explain the need in a conversation, let Claude assemble the package, and then save what comes back. That route is named **Create with Claude**, and it is reached by selecting **Add** on the your plugins page.